An endpoint administrator at a biotech firm is auditing a mixed fleet of Macs, Linux boxes and Windows laptops. On some machines she finds no settings file for the old Claude Science desktop app and suspects a broken rollout.

A missing file isn't a fault. The app, now closed because Claude Science is in Claude, kept the settings that admins deploy through device management in `config.toml` inside its default data folder:

```
macOS and Linux:  ~/.claude-science/config.toml
Windows:          %USERPROFILE%\.claude-science\config.toml
```

Every key in `config.toml` is optional, and the app starts with no file present at all. A machine without it was simply running with nothing deployed. To confirm what her team pushed to a given member, she checks that path in the member's own profile, since the file is per member.